**Removing or enumerating RBAC groups in Rust**

When a role-based access control (RBAC) group has to be removed through anthropic-sdk-rust, Anthropic's Rust SDK, the request is `DELETE /v1/organizations/rbac_groups/{rbac_group_id}` and the result is a `BetaDeletedRbacGroup`. The beta method behind it is `client.beta().organization().rbac_groups().delete(RbacGroupDeleteParams)`. To see which groups exist, `GET /v1/organizations/rbac_groups` supplies a `Page<BetaRbacGroup>`, and that request is made by `client.beta().organization().rbac_groups().list(RbacGroupListParams)`.

```rust
// delete_params is an RbacGroupDeleteParams
// DELETE /v1/organizations/rbac_groups/{rbac_group_id}
let removed = client.beta().organization().rbac_groups().delete(delete_params).await;
```